Server code that must know a customer's link state doesn't have to rely on someone opening the Claude Console. In the Claude Platform OAuth beta, the back end authenticates as its app's operator service account and reads the customer's user profile. Two additions complete the request: the app's client ID in `oauth_app_id`, and the beta header value `user-profiles-search-2026-08-30`. The field to inspect in the response is `connection_status.type`, and the call itself is `GET /v1/user_profiles/{id}` on `api.anthropic.com`.